**An Owner just handed me a fresh setup token for our Claude Enterprise MCP tunnel. We're on Helm, so how do I swap out the bad one?**

Recreate the `tunnel-setup` Secret, which holds the token under the key `setup-token`. If the existing Secret contains the wrong credential, record which credential it is before deleting anything. Then run this and paste the token when prompted:

```bash
kubectl -n mcp-tunnel delete secret tunnel-setup --ignore-not-found
(
  printf 'Setup token: '; read -rs TOKEN; echo
  [ -n "$TOKEN" ] && printf %s "$TOKEN" |
    kubectl -n mcp-tunnel create secret generic tunnel-setup \
      --from-file=setup-token=/dev/stdin
)
```

Success looks like `secret/tunnel-setup created`. An install with another install name uses that name instead of `mcp-tunnel`. Docker Compose installs skip this step entirely, since setup asks for the token itself. Research preview tunnels need release 3.0.0 or later for this procedure.